**Can view** is the narrowest access to the Security posture page in claude.ai: the member sees the page and can do nothing else there. **Can manage** adds attesting and clearing attestations, though not turning the page off and on. Both are settings in a custom role's **Security posture** row. A member who fits several sources gets the first in this order: **Owner**, **Primary owner**, or **Owner access**; then **Can manage**; then **Can view**.